**Q: Writing a catch block inside anthropic-sdk-typescript. What are the house rules for getting the message, spotting a cancellation and logging?**

The CLAUDE.md of the Anthropic SDK for TypeScript has one rule for each.

To format a caught value, use `castToError` or this expression:

```ts
e instanceof Error ? e.message : String(e)
```

Don't write the cast form:

```ts
(e as Error).message
```

To detect an abort, call `isAbortError(err)` from `src/internal/errors.ts`. An `instanceof` check is not the accepted way to do it.

To log, go through the client's logger, which you get with `loggerFor(client)`, and leave `console` alone.